**Seconds bought with money alone**

Lowering effort on the Claude API gives up some capability in return for fewer tokens, and moving to a different model changes what the application can do. One tradeoff avoids that kind of loss, because the model that handles the request stays exactly as it was and only the bill rises. That option is fast mode, controlled through the `speed` field on the request. Since its price is counted in dollars, it is ranked ahead of the other latency tradeoffs, though it still goes through the application's eval like every other lever.